The top-level `id` in a Claude Managed Agents webhook payload is the event's identifier, with a value such as `whe_9d5c1f7e...`. It is the same value as the `webhook-id` HTTP header on that delivery, so header and body agree on which event is being reported. It should not be confused with the nested, deprecated `data.id`, which in a `session.status_idled` payload holds a session ID like `session_01XYZ...`.